**Claude Platform on AWS: which Admin API endpoints work?**

Only these five groups are available:

- **Workspaces:** create, get, list, update, and archive on `/v1/organizations/workspaces`.
- **External keys,** for customer-managed encryption keys (CMEK): register, get, list, update, and delete on `/v1/organizations/external_keys`. A key is validated when you attach it to a workspace.
- **Telemetry destinations.**
- **Compliance settings:** get and update on `/v1/organizations/compliance_settings`, to read and change the Compliance API setting.
- **Usage and Cost Analytics API (beta):** `/v1/organizations/analytics/usage` and `/v1/organizations/analytics/cost`.

Anything outside that list, such as the member, invite, or API key endpoints, isn't available on Claude Platform on AWS. Send the requests to the platform's base URL with the platform's credentials.